Musicians using an online mastering service see a frozen chat for minutes, because the Python backend finishes processing a track before it replies to Claude's tool call.

Async tools on the Messages API remove that freeze. When Claude calls the slow tool, start the work in the background, track it by `tool_use` id, and answer at once with a `tool_result` whose `status` is `"running"`:

```python
from concurrent import futures

executor = futures.ThreadPoolExecutor()
running = {}  # futures, by tool_use id

def start_mastering(tool_use_id, track):
    running[tool_use_id] = executor.submit(master_track, track)  # your slow function
    return {"type": "tool_result", "tool_use_id": tool_use_id,
            "content": f"Started mastering {track}. It is still running.",
            "status": "running"}
```

Claude keeps working, and the outcome goes out later in a second `tool_result` for that id. The wait tool (`wait_20261101`) also has to be declared in `tools`. Quick tools, such as a track-list lookup, run inline and return a final result as for any tool call.